**I'm new to the Playground plugin. With the code map template, am I right that the diagram is just a picture, and I write my feedback to Claude somewhere else?**

No, the feedback is entered on the diagram itself. In the code map template of the playground skill (part of the Playground plugin in Anthropic's claude-plugins-official repository), the architecture diagram is drawn on an SVG canvas, and you click a component to attach a comment to it. Those comments become part of the prompt that the playground generates, which you then copy back into Claude. The map also has two kinds of filters, one for layers and one for connections, so you can narrow the view to a specific part of the system while you review it.